**Why would I set `clear_at_least` just because I use async tools?**

Default context editing has been fine for me so far.

**Answer:** Tool result clearing (`clear_tool_uses_20250919`) on the Claude Messages API leaves async calls alone. A call that you answered with `status: "running"` stays in place with all its results, even after it has ended. Those results can keep the prompt above the trigger, which is an `input_tokens` trigger by default. While the prompt stays over, each new ordinary tool result can cause an older ordinary one to be cleared, and every such clearing invalidates the prompt cache. Setting `clear_at_least` makes the clearing happen in larger batches, so you aren't exposed to a cache invalidation on each new result.